**84% against a 90% requirement**

Forty-two correct answers out of 50 comes to 84%, short of a required 90%. Claude Haiku 4.5 landed there in an eval recorded in August 2026, while both Claude Opus 5 and Claude Sonnet 5 reached 100% using the same prompt and reports. The finding is specific to one prompt and one job, pulling three fields out of project reports, and results will differ on newer models. It comes from Claude Academy's demo about Meridian, a fictional engineering consultancy choosing a model.